Sam edits a community newsletter and uses AI for drafts. Sometimes the results impress him and sometimes they disappoint, and he cannot tell in advance which it will be. He wants general grounding rather than a tour of one product.

The "Become AI fluent" group in Claude Academy includes two courses suited to that goal. "AI Fluency: Framework and foundations" has 14 lessons and takes 4 hr. "AI capabilities and limitations" has 13 lessons and takes 3.5 hr, and its title speaks to Sam's question about what AI can and cannot do. Both courses include 1 quiz and a completion badge. Sam can find them at academy.claude.com/courses and should plan for 7.5 hours to complete the two.